An apply keeps failing for the developer of a restaurant-ordering assistant, and the error on screen is too short to explain why. The configuration manages Claude Platform resources with the Anthropic Terraform provider (`anthropics/anthropic`). The developer considers routing traffic through a home-made proxy to see what is sent and what comes back.

The provider can log this itself. Setting `TF_LOG_PROVIDER=DEBUG` makes it log every request and response:

```bash
TF_LOG_PROVIDER=DEBUG terraform apply 2> provider.log
```

This command sets the variable for one run and redirects standard error to `provider.log`, where the developer can read the failing exchange. In logged requests and responses, the provider redacts its own credentials and every field that the schema marks as sensitive. A secret can still appear elsewhere, so check the file before sharing it.